When a Claude Managed Agent is to be archived and the moment logged, PHP code needs the stored agent ID and one call. The response carries the timestamp in its `archivedAt` property, a date object that supports the ATOM format constant. In the PHP SDK, the method doing this is `archive()` on `$client->beta->agents`.

```php
$result = $client->beta->agents->archive($agent->id);
$archivedTime = $result->archivedAt->format(DateTimeInterface::ATOM);
```